A help-desk product built on Claude Managed Agents has two consumers of each session. A web widget shows the agent's reply as it is typed, and a backend job saves replies into the ticket history. The backend engineer wonders whether his job must also stitch text fragments together, and whether the stitched text is what should be saved.

It needs neither. The fragments come from event deltas (beta), which preview response text while the model generates it. These previews are a best-effort display aid. The authoritative record is always the buffered `agent.message` event, emitted once the model request completes.

A client that ignores previews still gets a stream that is complete and correct. The ticket job can therefore read only `agent.message` events and store their content. The widget uses previews for display and swaps in the buffered message when it arrives.